**Roles of `video-sdk-api.md` and `examples/` in the Zoom plugin**

`video-sdk-api.md`, the Video SDK API reference in the partner-built Zoom plugin's `rest-api` skill, is meant for endpoint discovery and inventory. It assigns a different job to the skill's `examples/` directory, which it refers to as `../examples/`: that directory is for orchestration patterns. The reference warns that the examples should not be treated as the canonical source of path names.